Proposals pulled from claude.ai chats won't open in Word, reports the sales team at a solar installer, whose developer attaches them to customer records. In a text editor, the downloads turn out to be plain prose carrying the original file name.

The download isn't corrupt. The file content endpoint of the Claude Compliance API, for Claude Enterprise organizations, streams what claude.ai stored, and that can differ from what the user uploaded. Some documents attached to chats, for example Word files, PowerPoint files, and some PDFs, are stored as the text that claude.ai extracted from them. The endpoint returns that text under the original name, and the Compliance API offers no way to get the original document. Images can likewise be a processed copy instead of the uploaded bytes.

The developer can keep the extracted text for reading and search, and must obtain originals from somewhere else.